Autocomplete keeps coming up short for a Go developer adding a Claude assistant to a warehouse label-printing tool. She types `client.` and `anthropic.`, looks for names that begin with "Agent" or "Environment", and wonders whether she installed the wrong package.

She is looking one level too high. In the Anthropic Go SDK, Claude Managed Agents resources live under the client's `Beta` namespace: `client.Beta.Agents` for agents (persistent objects holding model, system prompt and tools), `client.Beta.Environments` for environments, and `client.Beta.Sessions` for sessions, the runs that refer to an agent. The parameter types carry a `Beta` prefix too, such as `anthropic.BetaEnvironmentNewParams` and `anthropic.BetaSessionNewParamsAgentUnion`.

```go
// Method under client.Beta, parameter type prefixed with Beta
environment, err := client.Beta.Environments.New(ctx, anthropic.BetaEnvironmentNewParams{
    Name: "label-env",
    // Config goes here
})
```

Typing `client.Beta.` for methods and `anthropic.Beta` for types brings her to the right names.